At the end of each month, an accounts payable specialist named Tomás reconciles his employer's cloud spending. When he hears that an engineering group plans to start using Anthropic's AI models, he asks whether a new bill from a new supplier will arrive for him to track.

If the group uses Claude in Microsoft Foundry, the charges come through Azure. Claude usage in Microsoft Foundry appears on the customer's Azure invoice, alongside the other services listed there. Anthropic calls this consolidated billing and says that it simplifies expense management. Tomás would therefore look for the Claude usage on the same Azure invoice he already reviews. This follows from how the offering works in general: customers build with Claude in Microsoft Foundry using the Azure billing they already have.